Older tool use events in Claude Managed Agents (beta) may show an outcome without stating which permission policy caused it. The outcome in `evaluated_permission` supplies the answer: `"ask"` should be interpreted as the `always_ask` policy, and `"allow"` as the `always_allow` policy. This rule covers events recorded before the introduction of the `evaluation` field, which such events do not contain.